**A helper tool reached a host that was never listed**

Priya, a platform engineer at a game studio, limited which hosts her team's coding sessions may contact. Later she finds that a small helper server on a teammate's Mac called an unlisted host during a session, although ordinary terminal commands were blocked.

The sandbox in Claude Desktop Code sessions limits shell commands, and some things run outside it even where it is running:

- hooks that run a command
- local (stdio) MCP servers, like the teammate's helper
- Claude Code mods
- other processes that Claude Code starts

Each of these can reach hosts missing from `allowedEgressHosts`, the key behind the network sandbox. They can also change files outside `allowedWorkspaceFolders`, the key behind the filesystem sandbox, and read files that `blockReadsOutsideWorkingDirectories` hides from shell commands. Priya has to review these components separately from her sandbox settings.